Hiding Claude's status notes from the screen doesn't remove their cost. When Claude writes a short note between tool calls on the Messages API, the complete note is charged, shown or not. The visible summary isn't what sets the billed length. In billing terms, these progress updates, whose display setting is in beta, are output tokens counted at full length.